Developing ideas, working on story and the Beat Map, the Script Draft, characters and Midjourney prompts, acting, and editing are among the tasks in Delulus Productions filmmaking course work that one part of the Delulus Director plugin is meant for. That part is intended for use with the Delulus Director connector, which the same Claude marketplace plugin also includes. Its name is course-routing.